If a Compliance API client meets an unfamiliar status while reading a file's Microsoft Purview sensitivity labels, it should handle the file as though the labels were never read. The known values of `type` in `purview_sensitivity_labels` (beta, Claude Enterprise) are `found`, `unreadable`, `not_applicable`, and `not_checked`, and anything else maps to the last one. That last value covers a read that didn't finish and a read that Anthropic didn't perform, as with a file larger than 30 MiB. Both situations are reported as `not_checked`.